The maintainer of a Rust static-site generator adds a command that has Claude draft long tutorial pages. The page writer already accepts the result of `client.messages().create()`, and the maintainer wants much longer drafts without changing that function or matching on individual events.

In the Anthropic Rust SDK, two calls cover this. `.create_stream()` opens a Claude Messages API stream and keeps the HTTP connection alive with server-sent events. `.accumulate()` then collects all of the stream's events into a complete `Message` object, identical to what `client.messages().create()` returns.

This matters most for requests with large `max_tokens` values, where the SDK requires streaming to avoid HTTP timeouts. The maintainer replaces the plain create call with `.create_stream()` followed by `.accumulate()` and passes the resulting `Message` to the existing page writer.